**The shared tag format of `read_page` and `find`**

`read_page` labels every element in the accessibility tree it returns with a reference such as `[ref_2]`, and `find` presents its results in that same tagged format. Both belong to `browser_toolset_20260801`, the Claude API's browser use tool, whose calls your application executes. The input to `find` is a natural-language `query`:

```json
{ "query": "add to cart button" }
```

A `find` result holds no more than 20 matches. The API tells Claude about output conventions like this one without enforcing them, so your code applies the limit.